A first-year research associate has been asked what a listed company is worth compared with its rivals on the stock market, and she doesn't know where to begin. The method she needs is trading comparables, or "trading comps". It is described in `valuation-methodologies.md`, a reference file of the initiating-coverage skill in the equity-research plugin of Anthropic's anthropics/financial-services GitHub repository. Trading comps value a company by how similar companies are valued in the public markets, so the result reflects current market sentiment and relative valuation. The file sets out six steps for her to follow:

1. Select comparable companies.
2. Gather financial information.
3. Calculate valuation multiples.
4. Analyze and select multiples.
5. Apply multiples to the target company.
6. Select the appropriate multiple.